**Who hears about it when our Claude Platform encryption key gets revoked?**

We have a big organization, and I'd like to know whose inbox to check if somebody turns off our key by accident.

**Answer:** Anthropic usually emails the members of your organization who can manage encryption keys. This applies when a customer-managed key (CMEK), the key you hold in your own key management service and attach to a workspace, is revoked or disabled. The recipient differs on Claude Models on Google Cloud (Anthropic managed) and Claude Platform on AWS, where the email usually goes to the person who completed your organization's setup. Whoever gets it should re-enable the key or restore Anthropic's access. CMEK is offered through Enterprise Frontier Safeguards (in beta) or Enterprise Data Controls.